# Code review: a field rename in a Beta MCP extension

The pull request below changes a hypothetical Model Context Protocol (MCP) extension at the Beta stage. It renames a field and, to mark the change, gives the extension a new identifier in the `extensions` field where peers advertise support:

```json
"extensions": {
  "io.modelcontextprotocol/my-extension-v2": {}
}
```

**Comment 1: this is a breaking change.** Any modification that makes existing implementations fail or behave incorrectly counts. Removing or renaming fields qualifies, as do changing field types, altering the semantics of existing behavior and adding new required fields.

**Comment 2: consider an additive alternative.** Beta extensions should prefer additions such as a new optional field or a capability flag in the settings object. If the rename is needed, it is allowed, but such changes should be rare and batched, announced in the Working Group or Interest Group first, and recorded in a changelog.

**Comment 3: keep the identifier.** Breaking changes do not get a new one. A `-v2` identifier is only for cases where old and new behavior must coexist under one protocol revision, and nothing here needs that.

**Comment 4: add a `revision` instead.** An Experimental or Beta extension that breaks compatibility should add or increment a `revision` string in its settings object so that peers can detect a mismatch. With no `revision` present, peers assume the initial revision. The value here is illustrative:

```json
"extensions": {
  "io.modelcontextprotocol/my-extension": {
    "revision": "2"
  }
}
```

A peer that receives a `revision` it does not know should leave the extension disabled.

**Comment 5: reviewers.** The Extension Maintainers approve this change. Core Maintainer approval is needed only for a stage change, which this is not.